Each restaurant on a reservations platform gets its own agent, and a script named `gen.py` prints the definition from a template. The developer wants that output sent as the request, and wants nothing sent when the script crashes halfway.

For Anthropic's `ant` CLI, which exposes the Claude API as shell subcommands, the pattern is to capture the output in a variable and then pass it on:

```sh
body=$(python3 gen.py) && ant beta:agents create <<<"$body"
```

Capturing first means the JSON or YAML body is complete when `ant` starts. That matters because `ant` checks stdin once and waits at most 10 ms, which makes a direct pipe from a running script unreliable. The `&&` keeps `ant` from running if `gen.py` fails. The `<<<"$body"` part is a here-string, available in bash and zsh. Agents belong to Claude Managed Agents, a beta resource reached through `beta:`.